**Lists that change, and lists that run long**

Hana's MCP server adds tools while it runs and exposes many pages of resources. In the MCP Inspector she sees only a flagged indicator when tools change, and she can't check her paging because every page arrives merged.

Two fields in the server's Inspector catalog entry change this, and both default to `false`. With `autoRefreshOnListChanged` on, the Inspector refreshes the tools, resources and prompts lists when `list_changed` arrives instead of only flagging the indicator. With `paginatedLists` on, it fetches the lists one page at a time instead of aggregating every page on load.

```json
{
  "type": "http",
  "url": "https://api.example.com/mcp",
  "autoRefreshOnListChanged": true,
  "paginatedLists": true
}
```

`paginatedLists` is web only. The TUI, the Inspector's terminal interface, always loads every list in full, so Hana checks paging in the web client.